**Keeping an inline-gem Ruby script steady**

Kofi's team shares a skill whose Ruby parser lists its gems at the top of the file. He wants it to behave the same next quarter as today, and a colleague reports that it acts oddly when run inside one particular Ruby project.

Both concerns are known for Ruby scripts in Agent Skills that use `bundler/inline`, the Bundler feature for declaring gems directly in a script. First, this approach has no lockfile, so the version has to be pinned explicitly on the `gem` line:

```ruby
require 'bundler/inline'

gemfile do
  source 'https://rubygems.org'
  gem 'nokogiri', '~> 1.16'
end
```

Second, the surroundings matter. An existing `Gemfile` or `BUNDLE_GEMFILE` env var in the working directory can interfere with the inline declaration. Those are the two things Kofi should look for in his colleague's setup.